A CI pipeline can pass while tests that ought to run are being skipped silently. For that reason, a green result paired with a shrinking set of executed tests counts as a coverage incident and should not be read as a quiet day. The illustration behind this lesson involves 44 stale skip rules surfacing from a secondary store, fixed by reverting a read-mode flag. It is sample content: an example incident entry, labelled INC-example, in the `lessons.md` template of Anthropic's On-Call Kit.